**Before I enable shell access for Claude, do I have to send an `anthropic-beta` header? A coworker insists the bash tool is still gated behind one.**

No header is needed. Your coworker is probably remembering the earlier version of the tool. The bash tool lets Claude request shell commands that your own application runs, and its current version, `bash_20250124`, requires no beta header. It is accepted by every model from Claude Sonnet 3.7 (now retired) onward, which includes all current Claude models, and it is the version that new integrations should use. In the Python SDK, an ordinary `client.messages.create` call is enough:

```python
client = anthropic.Anthropic()

response = client.messages.create(
    model="claude-opus-5-6",
    max_tokens=1024,
    tools=[{"type": "bash_20250124", "name": "bash"}],
    messages=[
        {"role": "user", "content": "Show how many lines are in notes.txt."}
    ],
)
```